Is the complaint about the invoice or about the wait? That question picks the right optimization workflow for an application on the Claude API. Treating slowness with cost levers can backfire, since some of them, batch processing most of all, make responses take longer. Within the claude-api skill, a project limited by response time uses `latency-optimize`, while a project limited by what it spends uses the sibling workflow `cost-optimize`.